**Sharing a workflow beyond one repository**

A command like the one below combines two names: `acme-tools` is a plugin, and `release-audit` is the `meta.name` of a script inside it.

```text
/acme-tools:release-audit
```

The prefix appears because Claude Code namespaces plugin workflows by plugin name. Teams that need one dynamic workflow (a subagent-orchestrating script) in many repositories distribute it this way, by including it in a plugin. The script goes in the plugin root's `workflows/` directory, unless the `workflows` manifest field names another location.